`sandbox` is the service to stop, and `cma-egress` joins it if you use the egress gateway, when you halt work for a Docker Compose upgrade of self-hosted Claude Managed Agents. Run the command in the old Compose directory:

```bash
docker compose stop sandbox
```

With the egress gateway, add `cma-egress` to that same command. Everything else in the stack keeps running, since the backup that follows needs the stack's database.